**I've heard the roadmap in Anthropic's Claude Cowork deployment guide runs for six months. Is that correct, and does it say anything about getting started?**

Six months is correct. Anthropic's guide to deploying Claude Cowork across the enterprise, which the company announced in an article dated April 29, 2026, lays out a six-month roadmap for moving from champion teams to organization-wide deployment. On getting started, the guide explains how to choose your first use case and how to structure a pilot evaluation. Between them, these parts address the opening decisions of a Claude Cowork rollout and the path from champion teams to the whole organization.